**What archiving a vault or environment does to a deployment**

Archive or delete the vault or environment that a Claude Managed Agents deployment relies on, and a run can fail with no prospect of a retry succeeding. The API responds by pausing the deployment. Recovery takes two steps in order: repair whatever caused the failure, then unpause the deployment, because Terraform doesn't do the resuming. In the Anthropic Terraform provider, the `anthropic_beta_deployment` resource shows this through its read-only `status`, which reads `paused`, and gives the cause in `paused_reason`.